**Requiring a person to approve each of Claude's actions**

Some Enterprise admins want the user, rather than Claude, to make the approval decision for tool use, file edits, and website browsing in Claude's combined chat and Cowork experience. One switch in Organization settings governs whether users may hand those approvals to Claude. While it is disabled, every action needs the user's own approval. Its name is Allow "Automatically approve" mode.